An Agent Skill is a folder, organized to hold instructions, scripts, and resources, and its job is to extend Claude's capabilities. The Claude API gives developers two ways to work with Skills. They can use the pre-built ones, which Anthropic maintains, or they can create custom Skills of their own, manage those over time, and use them in requests just as they would a pre-built Skill.